The interactive map in Claude on iOS displays the locations that Claude suggests, such as restaurants, stores and other destinations. Tapping any location on it shows more details. Selecting a location opens it in Apple Maps for navigation, with turn-by-turn directions. A request such as "Show me coffee shops within walking distance on a map" uses this feature. Suggestions based on the device's own location rely on the location tool, which Team and Enterprise plan members can't access at this time.